# Declaring the wait tool: consequences, one by one

To use async tools on the Claude Messages API, you list the wait tool in `tools`. Claude calls it when it has nothing to do or say until a slow call, one answered with `status: "running"`, gets its result. The declaration affects a request even when no call is running.

| Area | Consequence of having the wait tool |
| --- | --- |
| Prompt cache | Adding it changes `tools`, which invalidates the cache. Declare it on the first request. |
| `tool_choice` | It is one of the request's tools: `any` can pick it and `tool` can name it, where the model and thinking setting allow forced tool use. |
| Listed `fallbacks` | Every listed model must support async tools, or the request returns a 400 error. |
| `fallbacks: "default"` | The API skips models without support. If no model remains for the refusal's category, the refusal stands. |
| Advisor tool | Its `model` must support async tools, or the request returns a 400 error. |
| Batch processing | The request ends with an `errored` result, as does one with `status` on a tool result. |

The fallback and advisor rows apply equally to a request with a running result or a late result (a later `tool_result` for the same call). Fallback logic in your own code has a matching duty: the model it switches to must support async tools.

Removing the tool is restricted as well. Mid-conversation tool changes are supported, but a request containing a running result or a late result needs the wait tool available after its last message. Without it, the response is a 400 error.